Hoping to rebuild everything from the repository with one command, a developer of a board-game rules assistant lists what his Claude Managed Agents project needs: an agent, an environment, a rulebook PDF, an access token and a running conversation.

`ant apply`, in Anthropic's `ant` CLI (2.18.0 or later), handles the first two. It syncs agents, environments, skills, memory stores, vaults and deployments. It does not manage credentials, uploaded files or sessions, and each of those takes its own route. Credentials are added with `ant beta:vaults:credentials create` or an SDK. Files go through `files upload`, and sessions start from the IDs recorded in `claude-lock.json`:

```sh
ant files upload --file ./rulebook.pdf
AGENT_ID=$(jq -r '.resources["./agents/rules.md"].id' claude-lock.json)
ENV_ID=$(jq -r '.resources["./environments/cloud.yaml"].id' claude-lock.json)
ant beta:sessions create --agent "$AGENT_ID" --environment-id "$ENV_ID" --title "Task"
```

In the product itself, application code creates a session per task through the SDK's `sessions.create()`.